RainFocus is described in its own Claude marketplace listing as "the enterprise platform for event marketing and management." The same listing says the platform powers three kinds of events: large-scale conferences, trade shows, and field events. This description introduces the RainFocus connector, which gives Claude access to the event data that a customer holds in RainFocus.